A new sales coordinator at an industrial cleaning company has to prepare a Monday overview. Before asking Claude for help, he wants to know which kinds of records it can pull from the company's customer system, which is the Salesflare CRM.

Seven listing tools come with the Salesflare connector for Claude: `list_accounts`, `list_contacts`, `list_opportunities`, `list_pipelines`, `list_tags`, `list_tasks` and `list_users`. Alongside them is one more tool, `get_account_feed`. The names of the listing tools show what each one covers: accounts, contacts, opportunities, pipelines, tags, tasks and users. For an overview of deals and to-dos, the relevant ones are `list_opportunities`, `list_pipelines` and `list_tasks`. The connector reads CRM data according to the permissions of the connected Salesflare user, so those permissions govern what his overview can draw on.